When proposals for the Model Context Protocol (MCP) are evaluated, convergence is preferred over choice, composability over specificity, interoperability over optimization, and stability over velocity. Capability is likewise favored over compensation, demonstration over deliberation, pragmatism over purity, and standardization over innovation. Together these eight preferences make up the MCP design principles, which apply to Specification Enhancement Proposals (SEPs) and to extensions.